Claude Opus 5.6 targets long-running agentic coding and knowledge work and supports every effort level: `low`, `medium`, `high`, `xhigh` and `max`. Effort determines token spending. Begin at `medium`, set explicitly, as in this Python request:

```python
response = client.messages.create(
    model="claude-opus-5-6",
    max_tokens=4096,
    messages=[{"role": "user", "content": "Plan a refactor of this module"}],
    output_config={"effort": "medium"},
)
```

Then try the other levels on your own tasks. Use `low` where quality holds, and a higher level where the quality gain is worth the cost.